A portfolio manager named Yuki suspected a holding was cheap next to its rivals and wanted to see what it would be worth if it were priced the way they are. That question calls for trading comparables, the practice of valuing a company against similar traded peers. The Daloopa plugin for Claude includes a skill named comps for it, listed as "Trading comparables analysis with peer multiples and implied valuation." Peer multiples are the valuation ratios of similar companies, and the implied valuation is the value those ratios suggest for the company being studied. Yuki wanted both pieces, and comps lists both. The skill is separate from comp-sheet, which builds an industry Excel model with operational KPIs, and from dcf, which values a company through discounted cash flow.